An attestation activity is the record that the Compliance API Activity Feed keeps when a claude.ai Security posture attestation is made, changed or cleared. When a person caused the activity, it holds four details: their user ID, their email address at the time, and the IP address and user agent of the request. Any key that covers the organization and has `read:compliance_activities` or `read:org_audit` can read these details. Access continues after the person leaves the organization or their account is deleted.